A health journalist writing about AI in cancer care wants to know whether a hospital's summarization tool had been used on real clinical work at any volume, or only shown in demos.

For Banner Health, Anthropic's case study gives a count and a start date. The oncology pilot of BannerWise, Banner's AI platform powered by Claude Sonnet 4.5, had processed over 1,400 clinical notes since June 2025. In oncology, BannerWise helps physicians and medical scribes prepare charts by reviewing incoming records and summarizing a patient's oncology journey, treatment history and current status. The journalist can cite the figure accurately by keeping its limits attached: it covers the oncology pilot specifically, counts from June 2025, and reflects the total when the case study was written.